**When a marketplace pin is optional**

The pin on a plugin marketplace entry (a full commit SHA in `ref`, or `manifestSha256`) is optional for automatic installation in Claude Desktop on 3P in these cases: a private git repository whose `credentialKind` is `"userGit"` or `"credentialHelper"`, and a git or `url` marketplace on any host missing from Claude Desktop's public-host list. That second case carries a risk. A public host that isn't listed is treated as your organization's own server, so add a pin wherever people outside your organization can publish.